Anthropic's financial-statements skill, in the finance plugin of anthropics/knowledge-work-plugins, lists income statement presentation requirements under ASC 220 / IAS 1. All items of income and expense recognized in a period are presented. Operating and non-operating items appear separately, and income tax expense has its own line. Discontinued operations are presented separately, net of tax. The skill also states that extraordinary items are prohibited under both US GAAP and IFRS.